**Q: Is it true that someone outside IT at Jamf built an analytics dashboard with Claude without any help?**

Yes. Jamf's Facilities Director used Claude to create a dashboard that revealed office patterns at each company location, which provided context for data-driven facilities decisions. She built it on her own with no technical assistance. Anthropic's case study on Jamf describes it as the kind of one-off analytical tool that would never have cleared an engineering backlog. Melissa Dunham, Senior Director of Information Technology at Jamf, summed up the earlier situation this way: "Bespoke dashboard building for a specific question was impossible before."